Repeat requests that send an identical JSON schema to Claude Sonnet 5 run much faster than the first one, as long as the schema was last used within the previous 24 hours. The speedup exists because the Claude API has already compiled the schema into a grammar and saved the result. A schema used at 9 a.m. and again at 3 p.m. stays cached until 3 p.m. the next day. This is the automatic caching of structured outputs grammars on Claude 5.5 and earlier models and on Claude Mythos Preview.